Setting spend limits for many groups in Claude Enterprise is a task that admins can script, and the interface for doing so is the Admin API. Retrieving usage and cost data through an API is a separate job: the same data that appears in Claude Enterprise's analytics can also be obtained through the Analytics API.